A developer maintaining an invoice-processing service in .NET receives an automated pull request that moves the Anthropic C# SDK from 12.60.0 to 13.0.0. The two releases came out a day apart, so she is tempted to merge it like any other small update.

This upgrade deserves a closer review. Version 13.0.0 of the Anthropic C# SDK, released on 2026-10-21, added support for the new API version 2026-10-21, and the release marked that addition as a breaking change, meaning a change that can affect code written for earlier versions. Her next step is to treat the move from 12.x to 13.x as a major upgrade and run the service's tests against 13.0.0 before merging. A project that needs SDK support for API version 2026-10-21 finds it first in 13.0.0.